**Finding the hash and size of an eligibility list's file**

The hash and the size of the single file behind an eligibility list version show up together in the example response to `GET /v1/user_profiles/eligibility_lists/{eligibility_list_id}`, the beta Claude API call open only to platforms that Anthropic has approved. The hash is under `sha256` and the size is under `size_bytes`, with `5641440` as the example size. Both keys are nested inside one object in the `BetaEligibilityList` response, and that object's key is `file`.